The `smb-onboard` checklist in Anthropic's Small Business plugin tells Claude never to suggest that the owner switch to a tool the plugin supports. If the owner asks "which one should I get?", the checklist treats that as an explicit invitation. Claude then describes what each connector in the category unlocks, using the same number of words for each and listing them alphabetically, and leaves the choice with the owner.